**Q: Do I need separate truncation checks for plaintext and encrypted advisor results?**

One check covers both. With the Messages API's advisor tool (beta, type `advisor_20260301`), a call that reaches its cap carries `stop_reason: "max_tokens"` on either result variant, plaintext `advisor_result` or `advisor_redacted_result`, whichever advisor model you use. The encrypted form looks like this:

```json
{
  "type": "advisor_tool_result",
  "tool_use_id": "srvtoolu_abc123",
  "content": {
    "type": "advisor_redacted_result",
    "encrypted_content": "...",
    "stop_reason": "max_tokens"
  }
}
```

The signal appears only when you set `max_tokens` on the advisor tool definition. Once you detect it, you have a decision to make: raise the cap, or let the executor model continue with the partial guidance it received.